Ownership has to be proven for every Google Cloud project that sends requests, holds a key, or holds a bucket. The customer also needs Anthropic's approval to set keys and buckets, plus a Claude Console organization that is not managed through a cloud provider. Together these three items are what a customer of Enterprise Frontier Safeguards (EFS, in beta) on Google Cloud's Agent Platform must have to configure keys and buckets through the Claude API's beta data controls API.